A nightly cleanup job at Mei-Ling's analytics firm retires unused workspaces in the company's Claude organization. One morning the log shows only "409" for one of them, because the job records the status number and discards the body.

The job calls Archive Workspace in the Claude API's beta organization API, `POST /v1/organizations/workspaces/{workspace_id}/archive`. One error code specific to this endpoint comes with HTTP status 409: `storage_attached_during_archive`. The code is not in the status line. It is the value of `error.details.error_code` in the response body.

Mei-Ling updates the job to parse the body of every failed call and log `error.details.error_code` next to the workspace ID. She adds a separate branch for `storage_attached_during_archive`, so that case is reported by name. The endpoint can also return the Claude API's general HTTP errors, which her default branch handles.